# What the hooks do and what Claude is told to do

The Claude Code config in Anthropic's repository anthropics/cwc-long-running-agents pairs shell-script hooks with written instructions. The instructions live in `claude-code-config/.claude/CLAUDE.md`, an Apache-2.0 example file (Copyright 2026 Anthropic PBC) headed "Long-running conventions for this project", which covers a progress-file handoff, one feature at a time and proof before passing for a long-running agent. That file mentions three hooks, and for each one it adds something that Claude itself is responsible for.

| Hook | What the hook does | What `CLAUDE.md` asks of Claude |
|---|---|---|
| `verify-gate` | Denies writes to `test-results.json` until evidence, such as a screenshot or console log, has been opened | Do not try to work around it |
| `Stop` | Commits tracked changes at session end | Also `git add` new files and commit at meaningful checkpoints, with descriptive messages |
| steer | Delivers a human's messages, prefixed `OPERATOR STEERING:` | Treat those messages as higher priority than the current plan |

The three pairings differ in kind. With `verify-gate`, the hook blocks an action and the instruction tells Claude to accept the block. With `Stop`, the hook covers only part of the job: it commits changes that are tracked and it fires at the end of the session, while adding new files and committing midway are left to Claude. With steering, the hook carries the message, and the instruction explains who sent it and how much weight it has.

The config's README lists the scripts behind these as `.claude/hooks/track-read.sh` plus `verify-gate.sh`, `.claude/hooks/commit-on-stop.sh`, and `.claude/hooks/steer.sh`, which surfaces the content of `./STEER.md` to the agent once and then clears it.